**Sending a message to Claude Opus 4.6 on Bedrock from TypeScript**

A TypeScript application that calls Claude Opus 4.6 on Amazon Bedrock sets camelCase client options (`awsAccessKey`, `awsSecretKey`, `awsSessionToken`, `awsRegion`) and then awaits a request containing `model`, `max_tokens` and `messages`. This model lacks Bedrock support for API version `2026-10-21`, so stay on the last major version before it, which `npm install @anthropic-ai/bedrock-sdk@0` provides. The client is `AnthropicBedrock`, imported from `@anthropic-ai/bedrock-sdk`:

```typescript
import AnthropicBedrock from "@anthropic-ai/bedrock-sdk";

const client = new AnthropicBedrock({
  awsAccessKey: "<access key>",
  awsSecretKey: "<secret key>",
  awsSessionToken: "<session_token>",
  awsRegion: "us-west-2"
});

const message = await client.messages.create({
  model: "global.anthropic.claude-opus-4-6-v1",
  max_tokens: 256,
  messages: [{ role: "user", content: "Hello, world" }]
});
console.log(message);
```